**Summarizing a Claude conversation at a moment I pick**

*Our tutoring app has natural breakpoints, such as the end of a lesson. At those points I'd like the history boiled down so the student can keep chatting. Do I have to build that myself?*

Claude Platform has a feature for this: on-demand compaction, currently in beta behind the header `compact-2026-09-04`. The timing belongs to your application. When a lesson ends, send a single request that includes the `compaction` parameter, set to `{"type": "summarize"}`, along with the conversation so far. Claude answers that request with a summary, and no conversational reply comes with it. The student's next message then follows the summary, which stands in for the earlier messages, and the conversation carries on from there.